# Decision guide: connecting Claude Code to your engineering toolchain

Claude Code can integrate with three kinds of systems that most engineering teams already run: CI/CD, version control and observability platforms. The way to connect depends on the system.

**You want Claude Code in your build and delivery pipeline.** CI/CD stands for continuous integration and continuous delivery, the automation that checks and ships code. For this need, use the GitHub Actions integration, which is how Claude Code integrates with CI/CD.

**You want Claude Code to work with the history of your code.** Version control tracks changes to files over time. Claude Code covers this by supporting git operations.

**You want Claude Code to reach another platform.** An observability platform, for example, is a system a team uses to see how its software behaves while running. Claude Code can connect to various platforms via MCP servers. MCP is an open standard, and an MCP server is the component through which Claude Code reaches an outside platform.

| Your need | What to use in Claude Code |
|---|---|
| CI/CD | GitHub Actions integration |
| Version control | Git operations |
| Connecting to other platforms | MCP servers |

A team with several needs picks one row for each. Consider a group that hosts its code in git, runs its pipelines on GitHub Actions and watches production through an observability platform. It would rely on git support for version control, on GitHub Actions for the pipeline and on an MCP server to connect to the remaining platform.